# How to build a firewall allowlist for Claude Desktop on 3P

Claude Desktop on third-party (3P) has no single host list that fits every company. The hosts that a device must reach through your perimeter firewall depend on your inference provider, your settings, and the features you turn on, so start from your own configuration.

**1. Export the list.** Open the in-app configuration window and go to **Egress**. The app computes the allowlist from the current settings and can export it as a text file for your firewall team. If it differs from Anthropic's published host tables, follow the export for the app version that produced it.

**2. Add what applies to your devices.** The export isn't always complete. Check for hosts needed by:

* Optional features, including hosts that the **Egress** list can leave out
* In-app AWS sign-in
* An AWS profile that uses IAM Identity Center
* A credential helper, meaning the hosts that the script calls
* The Enterprise Admin Console
* Security updates for the virtual machine of tasks
* Certificate checks on Windows devices
* Earlier Claude Desktop versions, which need Sentry hosts and earlier update hosts and ports

**3. Write the rules.** Allow HTTPS traffic by hostname (SNI). Path-level rules aren't required. Hosts that Anthropic names explicitly, such as `downloads.claude.ai`, use HTTPS on port 443 unless their entry says otherwise, as it does for plugin updates over SSH.

URLs that you configure yourself need a closer look. A value such as `inferenceGatewayBaseUrl` or `otlpEndpoint` can name another port, and `otlpEndpoint` can use plain `http://`. The export writes such an entry as `host:port`.